The address for reaching the MCP Inspector, the Python MCP SDK's browser tool for testing MCP (Model Context Protocol) servers, appears in the terminal once the development server is up. Example output from Inspector version 1 in a Claude Academy course shows http://127.0.0.1:6274 as the Inspector's URL, while port 6277 belongs to the proxy server. The command that starts the development server and prints this local URL is:

```bash
mcp dev mcp_server.py
```